Deshawn, a DevOps engineer at a game studio, holds an Admin API key for his Claude API organization. He is writing a script that adds, lists and removes workspaces for a service account, and he wonders which credential it should use.

His key is the wrong one: all three of these endpoints, whose paths begin with `/v1/organizations/service_accounts/{service_account_id}/workspaces`, refuse Admin API keys. Each requires an OAuth access token with the `org:admin` scope, and there are two ways to get it.

The first is a command:

```
ant auth login --scope org:admin
```

The second is a workload identity federation rule; the name is abbreviated WIF. Anthropic's API reference points to the guide "Manage WIF with the Admin API" for more. A token from either route satisfies the requirement for the `POST`, `GET` and `DELETE` calls alike.